The finance lead of a nonprofit wants Claude costs per grant, and staff already keep each grant's work in a separate claude.ai project. The developer's first grouped request fails with a `400`.

Project breakdowns in the Usage and Cost Analytics API (beta, header `anthropic-beta: analytics-usage-cost-2026-08-24`) have an access condition. Grouping or filtering by `claude_project_id` or by project tags returns a `400` error for everyone except Claude Enterprise organizations with access to project tags. The developer should confirm both points before changing any code: the organization type and that access. Keys of a parent organization follow separate rules. Including chat and session tags offers no way around the condition, because the project tag rules cover them too.

Falling back to a per-team split has its own condition. `rbac_group_id` returns an error when teams aren't available to the organization. Dimensions such as `model` and `actor` apply to every organization.